**Four channels in a Zoom Contact Center integration**

Chat, Video, ZVA, and Scheduled Callback are the four channels that the partner-built Zoom plugin for Claude lists for Zoom Contact Center integrations. The plugin's architecture pattern, meant to work across Contact Center app, web, and mobile integrations, places all four together in one layer, apart from engagement state and persistence. That layer is named the Channel Service Layer.